Code that a model writes is untrusted code, which means a production application should run it inside a sandboxed environment. Passing it straight to Python's `exec` with no sandbox is not good practice. That caution accompanies the line below, which executes matplotlib code extracted from a Claude Opus 5.5 reply purely for demonstration:

```python
exec(matplotlib_code)
```

Both the line and the warning come from the Claude Cookbook's "Using Haiku as a sub-agent", a recipe published on March 13, 2024 that analyzes Apple's 2023 earnings reports.